**Q: Wouldn't it be sensible for Claude to do a quick lookup in iCapital to confirm the client's name before alts-brief starts its real data pull? I figured that's what happens.**

That is not how it works. The alts-brief skill in Claude for Financial Advisors tells Claude not to call a platform's tools itself to check the name first. Such a call is a read of the platform, and reads are dispatched to subagents, which is where name matching takes place.

Sometimes no read matches the name, because nothing was connected or nothing was found. In that case the brief states that the name and grain (the entity level, such as a household, IRA or trust) are as the advisor gave them.